Suppose you saved user settings in `~/.claude/settings.json` on your laptop, and one Claude Code session applies them while another doesn't. The difference can come from where each one runs. Sessions on your machine load the local CLAUDE.md, settings, and skills. A session that begins with a fresh clone of the repository and leaves your machine's `~/.claude/` unread is a cloud session.